Ngozi handles IT support for a small accounting-software team. Their office traffic goes through a proxy, and she has traced a recurring complaint to it: the proxy cuts off compressed responses, so Claude Code's replies arrive incomplete.

Claude Code 2.1.331 added an environment variable for this situation, `CLAUDE_CODE_DISABLE_RESPONSE_COMPRESSION`. It makes Claude Code ask for uncompressed model responses, which avoids the compressed ones that the proxy cuts off. Ngozi sets it in the environment of the developers who work behind that proxy.

She shouldn't apply it everywhere, though. The 2.1.331 changelog says the variable is not advised yet for self-hosted runners or for Remote Control, so she leaves it off in those setups.